Anthropic's policy-starter skill, in the ai-governance-legal plugin of the claude-for-legal repository, names model AI policy sources for Australia, Singapore and Canada. For Australia: Law Council of Australia AI guidelines, OAIC AI guidance, state law society guidance and the Australian AI Ethics Framework. For Singapore: the PDPC Model AI Governance Framework, MinLaw guidance and, for financial services, MAS AI fairness principles. For Canada: Law Society of Ontario/BC/Alberta AI guidance, OPC AI guidance and the TBS Directive on Automated Decision-Making.